A contractor writing a meeting bot for a training company needs to know which participants are presenting their screens at this moment, because the bot can't follow a share without a user ID.

In the Zoom Meeting SDK for Windows, the share controller answers that question. `IMeetingShareController::GetViewableSharingUserList()` returns an `IList<unsigned int>*` holding the IDs of the users currently sharing. The list is read with two methods: `GetCount()` gives the number of entries, and `GetItem(index)` gives the ID at a position. The share capture example in the partner-built Zoom plugin, in Anthropic's knowledge-work-plugins repository, checks for a null or empty list before reading from it. Here `g_shareController` comes from `GetMeetingShareController()`.

```cpp
IList<unsigned int>* sharingUsers = g_shareController->GetViewableSharingUserList();

if (sharingUsers && sharingUsers->GetCount() != 0) {
    unsigned int userId = sharingUsers->GetItem(0);
}
```